The main fraud-detection skill in anthropics/healthcare learns where a newly onboarded payer's claims database lives through `corpusDb`. It picks up again with `corpusDb=<that path>`, where the path is the absolute location of `~/.claude/data/healthcare/fraud-detection/data-cache/corpus.duckdb`. Printing that absolute path, once loading and validation are done, is what Claude is told to do in the last step of LOAD-CLAIMS.md, step 6, named "Hand off".